A user restricted by permission policies could end up with the organization-wide Claude Desktop 3P settings by leaving the Claude organization and rejoining it in no group. This is possible when **New member approval** is set to **Approve automatically**, so Enterprise Admin Console administrators who restrict users with permission policies must avoid that value. The warning goes with **Member invites**, which organizations without single sign-on can enable under **Organization settings > Organization and access**.